**I put the files Claude produced on the `results.jsonl` row alongside the inputs, since that seemed like the natural home. Did I get the claude-api skill's eval format wrong?**

For outputs, yes. The row's `attachments` are for input artifacts. An output artifact belongs on the trace turn that produced it, in the case's trace file (`traces/<id>_rep<k>.json`):

```json
{"role":"assistant","content":"...","attachments":[{"kind":"html","ref":"baseline/out/case_3.html"}]}
```

Have the runner write the actual file under the variant directory, which is `baseline` or `v<N>` depending on the version being run. The `ref` is then relative to the flow root, `.claude/hillclimb/<flow>/`, which is why the example path starts with `baseline/`. The full report viewer renders the attachment, while the lite report only links the trace file.